**When Claude billing details need to change**

New billing details for a web-purchased Claude Pro, Max, or Ultra subscription apply to the upcoming renewal, which is when the updated payment method gets charged. A subscriber enters the details in the payment update form and saves them by clicking "Update". The form is reached from Settings > Billing, through the "Update" button shown beside the payment method. People who subscribed through Claude for iOS or Claude for Android change their payment method in their app store account.